**Q: I read that managed `env` variables merge across sources in Claude Code. So why are the routing variables next to `apiKeyHelper` in our MDM policy not showing up?**

You've hit an exception to the merge. Claude Code v2.1.223 or later combines most of the `env` block per variable, but credential-paired routing is handled differently. Some credential keys, such as `apiKeyHelper` and `otelHeadersHelper`, are read only from the selected managed source, which is the one source Claude Code picks by rank. A source that pairs routing variables with such a key contributes those variables only when it is that selected source.

Server-managed settings from the claude.ai console outrank MDM, so when they are selected, your policy's paired routing variables drop out. Run `/status` to see which managed source is active.